Anthropic's Prompt Engineering Interactive Tutorial, in its Bedrock edition, asks contributors to make sure of three things before they send a pull request. First, they should be working against the latest code on the *main* branch. Second, they should check the open and recently merged pull requests in case someone else has already addressed the problem. Third, they should open an issue to discuss any significant work, with the stated reason being "we would hate for your time to be wasted."